A backend developer at a logistics firm has been asked to let the company's Claude Tag agents call an internal shipping service. She finds a working gateway on GitHub and wonders whether she can deploy it as it is and file bug reports upstream later.

The repository is anthropics/claude-tag-wif-gateway-sample, titled "Claude Tag Custom Gateway — Sample Implementation". It is a reference implementation of the gateway connection that the Claude Tag documentation describes under Federated cloud access, on the page "Connect a gateway". Its README opens with "Sample code. Not maintained and not accepting contributions." and states that it is not a supported product.

She should read the code alongside the "Connect a gateway" page, adapt it, and review it against her own security requirements before any production use. She should not plan on upstream maintenance or on contributing fixes back.